**Crop-and-offset for precise Claude coordinates**

Crop-and-offset means cutting out the region of interest, sending only that crop to Claude, and adding the crop's origin (its top-left position in the full image) to each returned coordinate. It protects small elements, which lose precision when an image is downscaled. A high-resolution-tier model is the alternative. Claude's spatial reasoning has limits, so inspect sample results by eye before running at scale. For a crop small enough that Claude does not resize it:

```python
crop_x, crop_y = 600, 350  # crop origin in the full image
x, y = 48, 22              # point Claude returned for the crop
full_x, full_y = x + crop_x, y + crop_y  # (648, 372)
```